Reconstructing the Claude API call is a shortcut that the claude-api skill's build-eval workflow tells an eval runner to avoid. It means taking the system prompt and model string found in the codebase and issuing a fresh request with them. Such a runner bypasses the application's retry logic, tool wiring and context assembly, along with anything else that happens between input arriving and Claude being called. The eval has to exercise that code, so the runner invokes the application itself.